With reasoning turned off, a 3D-printing troubleshooter sometimes names a cause in its opening sentence ("Your nozzle is clogged") and then lists evidence that points somewhere else. Adding "be sure before you answer" to the prompt was the developer's workaround.

The pattern follows from how Claude writes. A response is produced one token at a time, and a token is a word or a piece of a word. Without thinking, the opening tokens are already the answer, which leaves Claude no space to try an idea or spot an error beforehand.

Thinking on Claude Platform provides that space ahead of the answer. Work with several steps, including debugging, analysis and agent tasks, gains the most, and diagnosing a failed print fits that description. In a Messages API request to `claude-opus-5-6`, the developer sets `thinking` to `{"type": "adaptive"}` and reads the diagnosis from the `"text"` block.